**New to this: when Claude's browser use tool asks to read a page, can I just send back the raw HTML?**

Don't build reads from raw DOM source, the page's underlying markup. In your executor, the code that runs Claude's `browser_toolset_20260801` calls, build page reads from what the page renders: either the accessibility tree or the visible text. This keeps hidden text from reaching Claude, which matters because any page on the open web can contain text written to manipulate it.

A read based on the accessibility tree lists elements with reference tags that your executor assigns and Claude can use as targets later, like this:

```text
link "Documentation" [ref_1]
link "Getting started" [ref_2]
textbox "Search docs" [ref_3]
button "Search" [ref_4]
```